Spring.new built a platform that automates application development for business teams, using Claude on Google Cloud's Vertex AI. According to Anthropic's customer story, Claude operates autonomously throughout the platform's application-building process. That holds whether Claude is gathering data, examining files or building components based on what the user needs.